"Which feature is eating our budget, and who hit that error yesterday?" The product manager of a real-estate listing tool asks this every week. The tool uses Claude to write descriptions, answer buyer questions, and suggest prices, and the engineers answer by matching timestamps across spreadsheets. They also want test cases drawn from what agents and buyers really type.

OpenTelemetry traces from the Claude API and the Anthropic SDK address each request. A trace records one request's path through a system, so the team can debug requests that failed or ran slowly, and track latency and token spend. The same traces serve as material for building evals from real traffic. Each Claude request can also appear inside the listing tool's own application traces, linked to the user or the feature that sent it, which is how description writing gets separated from price suggestions.